# Design note: masking JWTs that sandboxed code still has to decode

**Problem.** A command-line tool run in the Claude Code sandbox reads a JSON Web Token (JWT) from a file and decodes it locally. The real token should stay out of the sandbox, yet the tool needs something shaped like a JWT.

**Approach.** A `mask` entry in `sandbox.credentials.files` accepts `"decode": "jwt"`. Claude Code then finds JWTs in the file with a built-in pattern, or with `extract` when that is given, and replaces each verified token with a structurally valid fake that code can still decode. When both fields are set, every capture is checked as a possible JWT instead of being replaced outright.

To keep most claims visible, add `maskClaims`, an array of at least one claim name that requires `decode`. Only the named top-level payload claims are masked, and the token is rebuilt around the modified payload. The path, claim and host below are illustrative:

```json
{
  "path": "~/.config/example/token.json",
  "mode": "mask",
  "decode": "jwt",
  "maskClaims": ["sub"],
  "onExtractNoMatch": "deny",
  "injectHosts": ["api.example.com"]
}
```

**Failure handling.** `onExtractNoMatch` governs two cases: no candidate verifies as a JWT, or no named claim matches. The default `"warn"` would leave the real file readable, so this design uses `"deny"`, which makes it unreadable. The third option, `"error"`, stops sandbox setup until the configuration is fixed. Claude Code turns `deny` into `error` when filesystem isolation is disabled or `sandbox.filesystem.allowRead` re-opens the path.

**Platform limit.** The masked copy exists on Linux and WSL2. On macOS with filesystem isolation on, Claude Code applies the `mask` entry as `deny` before `extract` or `decode` runs, so the tool cannot read the file.